**Fluency behaviors that a chat cannot show**

Whether someone is honest about AI's role in their work, or thinks about the consequences of sharing AI-generated output, plays out beyond the chat interface. Thirteen of the 24 behaviors defined with the 4D AI Fluency Framework are of this kind, while 11 can be seen directly in interactions with Claude on Claude.ai or Claude Code. Anthropic considers the hidden 13 arguably among the most consequential and said it planned to assess them with qualitative methods in future work. They are absent from the February 2026 AI Fluency Index, which reports on the observable 11.